`quickdesign_models`, `quickdesign_calculate_cost`, `quickdesign_design_list` and `quickdesign_brand_scrape` are four QuickDesign MCP tools that the quickdesign skill's tool table marks "(Phase 2)" with a cost of 0. In that order, they list active AI models with categories and cost shape, compute the exact credit cost for a model plus params, list the user's saved designs, and run a Brand DNA scrape of colors, fonts and logo.